**CARTO's administration and management tools**

CARTO's listing in the Claude marketplace includes ten administration and management tools. Six of them begin with `manage_`: `manage_users`, `manage_connections`, `manage_api_access_tokens`, `manage_oauth_clients`, `manage_named_sources` and `manage_data_observatory_subscriptions`. The other four are `admin_carto`, `get_workspace_info`, `organize_projects` and `delete`. CARTO states that Claude operates with the user's existing permissions and that actions are logged and attributable to the user.